**Q: Our Go chat backend shares a single Anthropic client across every user's conversation. To label OpenTelemetry traces by conversation, would I need a separate client for each chat?**

You can keep the shared client. In the Anthropic Go SDK, the OpenTelemetry conversation ID can be given as a request option on an individual call, with `option.WithOpenTelemetryConversationID`. It goes after `ctx` and `params` in `client.Messages.New`:

```go
message, err := client.Messages.New(ctx, params, option.WithOpenTelemetryConversationID("conv_42"))
```

Passed this way, the ID applies to that one call. Replace `"conv_42"` with the ID of the conversation the request belongs to, and include the option on each call you want labeled. A tracer provider must already be registered, or passed to the client, before the first call that should be traced.